**Q: I only measured my Claude API latency change on 20 of our 200 eval tasks. May I tell the team it's 18% faster?**

Don't quote the percentage. Measuring on a slice of the eval is an accepted fallback when the budget can't cover repeated runs on the whole set, including the two runs of the current setup that reveal the noise. The price of that fallback is precision: a result from a slice is a direction, not a number.

Tell the team that the change points toward a shorter wait, that it was measured on 20 tasks, and how many runs were made. A figure such as 18% needs enough repeats on the whole eval.